Volunteers at a community radio station share an agent that assembles playlists. One morning a finished run contains exactly the jazz hour the program director wanted, and she would like to ask its author what they requested. The station's developer is about to post in the group chat asking who launched it.

The Claude Console already records the answer for Claude Managed Agents (beta). On the Sessions page, `platform.claude.com/sessions`, the **Created by** column shows who started each session. The same list covers every session in the workspace and gives its status, agent, token usage, cost and creation time, so the developer can find the run by agent and time and then read the creator from its row.

Selecting the row opens the session viewer with the full transcript. The viewer is accessible only to Developers and Admins.